`openssl req` and `openssl x509 -req` are the two commands that issue the proxy's server certificate in the MCP tunnels quickstart (Claude Platform, research preview). The first makes the RSA 2048 key `data/tls.key` and a certificate signing request (CSR) whose CN is the tunnel domain. The second signs the CSR with the developer's CA for 90 days, while the CA itself is valid for 3650. On macOS/Linux:

```bash
openssl req -newkey rsa:2048 -nodes \
  -keyout data/tls.key -out /tmp/server.csr \
  -subj "/CN=${TUNNEL_DOMAIN}"
openssl x509 -req -in /tmp/server.csr \
  -CA data/ca.crt -CAkey data/ca.key -CAcreateserial \
  -out data/tls.crt -days 90 -extfile data/tls.ext
```